Two days are set aside in a sprint to write an adapter layer for a gardening Q&A widget. The assumption is that replies arriving through Azure will be shaped differently from the ones that the widget gets from the Claude API today.

The adapter has nothing to translate in the response body. Claude in Microsoft Foundry returns the standard Claude API response format, and that includes the `usage` object. Existing parsing code, such as Python that reads `message.content` after `client.messages.create(...)`, fits the Foundry reply.

The real differences lie around the body. The Python client is `AnthropicFoundry`, the endpoint follows `https://{resource}.services.ai.azure.com/anthropic/v1/*`, and `model` takes the deployment name. Foundry also includes `request-id` and `apim-request-id` in its HTTP response headers, which are worth saving for support cases.